**Q: I'm new to Zoom RTMS. Is it one WebSocket that I open to get meeting audio, or something more involved?**

It is two. The RTMS connection architecture reference in the Zoom plugin, found in the partner-built folder of the anthropics/knowledge-work-plugins repository, describes a two-phase WebSocket design that keeps the control plane apart from the data plane. Your server first opens a signaling WebSocket to the Signaling Server in Zoom's RTMS backend. That is the control plane, used for the handshake, start/stop commands and heartbeats. Your server then opens a media WebSocket to the Media Server. That is the data plane, where audio, video and transcript data arrive.